Repeatedly querying Claude Managed Agents to learn whether a deployment was paused or a new agent version was published became unnecessary on June 30, 2026. Those changes, along with failures of scheduled runs, could be received as notifications instead. The change was an extension of webhooks to cover agent events, deployment events, and deployment run events.